**Pull request description: fix request construction in our Claude API spreadsheet assistant**

*Problem.* Every request missed the prompt cache, and the flag meant to stop parallel tool calls appeared to do nothing.

*Change 1: settings fixed per conversation.* The old builder chose `tool_choice`, the thinking configuration and `output_config.effort` afresh on each turn. Variation in any of these is the likely cause when all tool-use requests miss the cache. Thinking configuration and effort level are now set once and held for as long as the cached conversation lasts. `tool_choice` is now stable as well. The alternative for that one setting is to put the `cache_control` breakpoint before the point of variation, which we did not need.

*Change 2: the chart tool is declared up front.* Previously it was inserted at the front of the tools array once a user asked for a chart, which is the likely reason that caching broke mid-conversation. It now appears in the very first request with `defer_loading: true`, and tool search loads it inline.

*Change 3: a guard on deferral.* An early commit marked every tool as deferred, and the API answered `At least one tool must have defer_loading=false`. The fix was to drop `defer_loading` from at least one tool. The builder now also refuses to defer the tool search tool, which must never be deferred.

*Change 4: earlier `disable_parallel_tool_use`.* We were adding it to the request that carried the tool results. A later request cannot alter tool calls that were already made, so the flag is now sent on the request that returns `tool_use`.